**The `session.start` event for Claude Code mods**

`session.start` is an event that a Claude Code mod (a plugin with a JavaScript or TypeScript hooks module, v2.1.287 or later) can handle. Its hook, or event handler, runs as the session starts, ahead of the first prompt. It runs again whenever the mod reloads. Returning `next(e)`, which passes the event along, lets the session start as usual.

```javascript
on('session.start', async ($, e, next) => {
  // Setup work goes here
  return next(e)
})
```